**Q: How do I start the customer support exercise in agent-sdk-workshop? Do I cd into its folder first?**

No, stay at the repository root. The customer-support breakout in Anthropic's agent-sdk-workshop repository is launched through the `workshop` script there:

```bash
./workshop breakout customer-support
```

The `breakout` argument selects a breakout exercise, and `customer-support` names this one. It starts the exercise for a tier-1 support agent that triages tickets, searches a knowledge base, and resolves or escalates each ticket. Once it is running, a reasonable first request is "Work through all open tickets in priority order.", which takes the agent across the four mock tickets in the queue.